# Worked example: a placeholder organization ID left in the config

Suppose an admin deploys the Claude Tag gateway sample (anthropics/claude-tag-wif-gateway-sample) from its example config, with no `organization_principals` entry and without editing the control entry. The example config lists the Control subject, a reserved test agent that is identical in every organization, under a placeholder organization ID. The real value appears in the **Connect a gateway** dialog and has this form:

```
wimse://identity.anthropic.com/org/<YOUR_ORG_ID>/agent/cagt_01YcVfxkQb6JRzqk5kF2tNLh
```

**First symptom.** No `principals` entry matches the organization's real control subject. During the console's connection check the control token gets 403, and the check reports that the gateway rejects everything.

**Second symptom.** While the placeholder remains, the organization's own unmapped agents are logged as `organization_not_in_config`. That reason is written, with the verified subject, when the control subject and `organization_principals` entries name other organizations. Pinning ordinary agents under `principals` does not alter this, because such entries do not count as naming an organization.

**Fix.** The admin replaces the placeholder value with the Control subject from the dialog and keeps `allowed_services: []`, so the control token maps to a principal without reaching any service. Adding an `organization_principals` entry would not substitute for this pin, as that entry never matches the reserved control agent.

**Neighbouring reasons.** `unmapped_subject`, also logged with the verified subject, means that no entry matches the agent. In a config with neither a control subject nor an `organization_principals` entry, every unmapped agent logs it. `service_not_allowed` is a later failure: it records subject, principal and service, and comes after the request's accepted line because the token and mapping passed before the service check failed.